**Q: I wrote my handler assuming one tool call per response from the Claude API. That's the limit, right?**

It isn't. Claude can request multiple tool calls in a single response. Take a calculator tool and a user who asks, "What's 10 + 10 and what's 30 + 30?" Claude might respond with two separate tool use blocks, one requesting 10 + 10 and another requesting 30 + 30.

A tool use block is Claude's request for your application to run a tool, so a handler that reads only one of them would leave the other request unanswered. Each block has its own unique ID, and your results need to carry the matching IDs when you send them back.